Production-grade observability that covers AI as well as general use is the offering of Pydantic Logfire. An all-in-one platform for building products is the offering of PostHog. Anthropic lists the two as partners for Claude tracing, so a team using either can view its Claude API and Anthropic SDK traces there. These OpenTelemetry traces, each describing one request from start to finish, are sent over the OpenTelemetry Protocol (OTLP).